`otlp_resource_attributes` is a telemetry key that an admin-hosted bootstrap endpoint can return to the Claude for Office add-in as part of a user's config. Its value uses the `key1=value1,key2=value2` format, matching the standard `OTEL_RESOURCE_ATTRIBUTES` variable, and it is merged into the OpenTelemetry Resource on every span. It is meant for collectors that require specific resource attributes for routing or attribution.

```json
"otlp_resource_attributes": "team.name=platform,deployment.environment=prod"
```